The bug hunting agent in `pr_review_crew`, the Claude Cookbooks recipe titled "Unblocking code review with the Claude Agent SDK", works with two copies of the code. One copy is the pull request's code, and the other is the code from before the pull request. The agent runs the same input on both copies. It handles the first of the recipe's three steps, finding bugs.